`"omitted"` is the default thinking display setting on Claude 4.7 and later models and on Claude Mythos Preview. That setting determines the text in the `thinking_delta` events of a Claude Messages API stream, and with `"omitted"` they carry none. Getting text on those models means choosing another value: `"summarized"`, `"updates"` (beta) or `"titles"` (beta).